**Will `cd` and exported variables persist between bash calls in Managed Agents?**

*Cloud environment, Claude Managed Agents beta, async tools. One call changes directory and sets an environment variable. Safe to assume the next `bash` call sees them?*

It may see them, but assuming so is unsafe. All scripts on a thread use the thread's shell, so the working directory and environment variables can survive from one call into the next, including a call from another script. The shell, however, can restart at any moment.

That cuts both ways: a call might inherit state that some other script left, or lack state that your script set earlier. Have each command set the directory and variables that it needs.